Teams deploying Agent Skills on the Claude API should depend on two safeguards: the manual review checklist and version pinning. The reason is that an upload through `/v1/skills`, the Skills API, gets no automated scan, even when it is done from the Claude Console. The Claude Enterprise feature that inspects custom Skills in claude.ai and Claude Cowork, Skill content scanning, leaves the API out of its coverage.